**Q: When my agent goes looking for a tool, how many does it pull into context? All the matches?**

By default, no more than five. Tool search in the Claude Agent SDK, which defers tool definitions until the agent needs a capability it hasn't loaded, returns up to five of the most relevant tools per search. Those tools enter the context and remain usable on later turns until the SDK compacts the messages in which the agent discovered them. Once that compaction has happened, the agent searches for them again the next time it needs them. Each search costs one extra round-trip, which for large tool sets is offset by a smaller context on every turn.